A computer science student, Oren, is writing the self-view box for a WPF study-group app. He knows the camera picture may arrive on a different thread from his window and asks what his handler should do first, and what it should do last.

The Zoom plugin's UI Integration Guide for Zoom Video SDK Windows answers with `OnPreviewVideoReceived` in `MainWindow.xaml.cs`. First it checks the `Dispatcher`, which WPF uses instead of `InvokeRequired` to reach the UI thread:

```csharp
if (!Dispatcher.CheckAccess()) {
    Dispatcher.BeginInvoke(new Action<object, VideoFrameEventArgs>(OnPreviewVideoReceived), sender, e);
    return;
}
```

When `CheckAccess()` is false, the handler re-dispatches itself with the same arguments and returns. On the UI thread, after a frame-throttling check, it shows the frame only if one exists:

```csharp
if (e.Frame != null) {
    SelfVideoImage.Source = e.Frame;  // WPF Image control
}
```

`SelfVideoImage` is the WPF Image control for the preview.